**Q: I passed `repo=acme/payments` in a Claude Code link and landed in my home folder. Isn't it supposed to clone the repo for me?**

The `repo` parameter finds an existing clone. In a Claude Code deep link, which is a `claude-cli://open` URL that launches a terminal session, `repo` takes a GitHub `owner/name` slug such as `acme/payments`. Claude Code resolves that slug to a local clone it has seen before and starts the session there. When you have no matching clone, the session opens in your home directory instead, which is what happened to you.

Claude Code learns about a clone when you run `claude` inside it. Clone the repository, run `claude` in that directory, and then click the link again:

```text
claude-cli://open?repo=acme/payments
```